The scheduled task behind a Claude-made iOS widget (beta on Pro, Max, and Ultra) is a job Claude sets up for content such as a morning digest. It keeps running after the widget is removed from the Home Screen, after signing out, and after the Claude app is deleted. Three actions stop it: asking Claude, deleting the task under Scheduled, or deleting the widget. The third has an exception, since deleting the widget doesn't stop a task in a project or a task the person made themselves.